**Q: If another process holds the lock, the Zoom plugin's `withLock` helper waits its turn and then runs my function, doesn't it?**

No, it skips the work. The Redis-style lock skeleton in the Zoom plugin's distributed meeting fallback reference (anthropics/knowledge-work-plugins) makes one attempt to acquire the key, and if the lock is not obtained it returns without running `fn`:

```ts
export async function withLock(lock: { acquire: (k: string, ttlMs: number) => Promise<boolean>; release: (k: string) => Promise<void> }, key: string, fn: () => Promise<void>) {
  const got = await lock.acquire(key, 10_000);
  if (!got) return;
  try {
    await fn();
  } finally {
    await lock.release(key);
  }
}
```

The key is acquired with a time to live (TTL) of 10,000 ms. When the lock is obtained, `fn` runs and the `finally` block releases the key, whether `fn` completes or throws.